**What's a "tenant" in Claude for Government? Is that the same as our bureau?**

The tenant is your agency's overall deployment of Claude for Government, and it is the top level of the three-level hierarchy of tenant, organizations, and users. A bureau would be modeled one level down: an agency might create an organization for each bureau, office, or program inside the tenant, or it might run everything as a single organization. The tenant itself is managed by a short list of people called tenant administrators, and holding that position is separate from any role a person has inside an organization.